**Throwaway questions that clutter the sidebar**

Jonah, a student on the Free plan, asks Claude dozens of one-off trivia questions and then deletes each chat by hand to keep his history tidy.

Incognito chats remove that chore. They are temporary conversations available to all Claude users (Free, Pro, Max, Ultra, Team and Enterprise plans). When starting a chat outside of a project, Jonah clicks the ghost icon in the upper right corner of the screen. The conversation isn't saved to his chat history or to Claude's memory, and Claude won't pull from it when searching previous conversations. When he wants Claude to start remembering again, he closes the incognito chat.

One caveat applies if he later uses a Team or Enterprise plan account: there, incognito chats are still included in standard data exports and follow the organization's data retention policies.